# Self-test: dynamic workflows in Claude Managed Agents

Dynamic workflows lets an agent write a workflow, a program that runs many agents, and start runs of it. Try each question before reading its answer.

**1. What kind of task is the feature meant for?**
One that is too large for a single conversation, such as a review of hundreds of documents.

**2. Who writes the workflow, and are all workflows built alike?**
The agent that the session runs writes it for the work that you describe. Phases and agents are particular to each workflow.

**3. A draft should be revised until a reviewer accepts it. Can a workflow do that?**
Yes. Inside a phase, which is a named stage of the run, the program can repeat work and choose its next step from an agent's result. The loop can stop when a review passes or when a set number of rounds is used up.

**4. Is the feature generally available?**
No. Claude Managed Agents is in beta, with the beta header `managed-agents-2026-04-01`. The beta is offered on the Claude API, Claude Platform on AWS, and Claude Models on Google Cloud (Anthropic managed).

**5. Which models with a 4.x version are supported?**
`claude-opus-4-8`, `claude-opus-4-7`, `claude-opus-4-6`, `claude-opus-4-5-20251101`, `claude-sonnet-4-6` and `claude-haiku-4-5-20251001`.

**6. Which other models are supported?**
`claude-fable-5-2`, `claude-fable-5-1`, `claude-fable-5`, `claude-mythos-5-2`, `claude-mythos-5-1`, `claude-mythos-5`, `claude-mythos-preview`, `claude-opus-5-6`, `claude-opus-5-5`, `claude-opus-5`, `claude-sonnet-5-6`, `claude-sonnet-5-5`, `claude-sonnet-5` and `claude-haiku-5-5`.